AWS credentials can live in several places: an AWS SSO session, an IAM role, the shared file `~/.aws/credentials`, environment variables, or another source supported by the AWS SDK. Together these make up the standard AWS credential chain. Claude Code, when routed through Claude Platform on AWS, uses that chain to obtain the credentials for signing requests as an IAM principal, and the signing method is SigV4.